**Forum reply: "Wasn't the advisor setup the top scorer?"**

> I remember that Opus plus a Fable advisor beat everything on Anthropic's coding benchmark. Should I just build that?

You are recalling the August 2026 result on Anthropic's internal agentic-coding benchmark of 370 repository tasks. An executor model (Claude Opus 5) did the work and consulted an advisor (a pre-release snapshot of Claude Fable 5.1). Run on August 24 to 25 with five attempts per task, it cost $6.21 USD per attempt and was the most accurate configuration measured up to then.

The economics looked different a month later. In August, advice made the executor cheaper: Claude Opus 5 spent $1.26 less per attempt than it did alone at its default, covering about half of the $2.47 consultation bill. In September, with Claude Opus 5.5 at `high` effort and the released Claude Fable 5.1, the executor spent $1.36 against $1.38 without advice. Almost none of the $1.55 in consultations came back.

The September pairing did score higher than its executor: 90.1% at $2.92 per attempt, compared with 88.4% at $1.38 for Claude Opus 5.5 alone at `high`. If your baseline is Opus 5.5's default, `medium`, the trade was 3.5 points for about 3.5 times the cost.

One more detail affects how you read the 90.1%. Advisors are not always reachable. The advisor was turned away under load in 279 attempts, and those were re-run, whereas attempts with timed-out consults were left in. The score therefore reflects timeouts but not turn-aways, across 1,845 scored attempts.

Name the executor version you plan to use, then test the pairing against that model alone.